**Old conversations lingering after a switch**

During code review at a hotel group, Lena notices odd behavior in the iPhone app's Zoom support feature. After a guest moves from one support channel to another, the app sometimes has two sessions, or an outdated one remains.

The iOS Common Issues page in the contact-center skill of the partner-built Zoom plugin for Claude (repository anthropics/knowledge-work-plugins) describes this as "Duplicate or Stale Channel Sessions." Its stated cause is a previous service instance left active during channel switches.

The page's fix has two parts, and it applies when changing the channel or campaign context: end the current engagement, and rebuild the service item. Lena reads the switching code with both steps in mind. She asks the author to end the engagement in progress and to rebuild the service item at each place where the app changes channel or campaign context.